Some support work is needed a single time, and some should happen whenever a ticket arrives. A Claude marketplace plugin offers both modes: a one-time run started from a chat, or an automation applied to every new ticket. Either way, the work is carried out through Zapier. The listing for this plugin gives its name as Zapier for Customer Support.